`GET /v1/user_profiles/{id}` retrieves a user profile from the Claude API, and it's how a handler sees what changed after a user profile event from the organization webhooks beta (delivery of those events isn't live). Pass the event's `data.id` as the ID. The Python SDK method is `client.user_profiles.retrieve()`, TypeScript uses `client.userProfiles.retrieve()`, Go uses `client.UserProfiles.Get()`, and the CLI command is `ant user-profiles retrieve`. A `404` response means the profile was deleted.